**Why a scheduling message should name a timezone**

When you ask Claude in Slack to post something on a recurring basis, write the timezone into the request. A phrase like "every Friday at 3pm Pacific" or "every Monday at 9am Pacific" makes clear which local time you mean, while "every Friday at 3pm" leaves the zone unstated. The timezone matters because the schedules behind Claude Tag's recurring work, such as weekly digests, run in UTC.